**Listing vaults with a gcloud access token**

Developers who authenticate through `gcloud` can fetch their vaults by placing an application-default access token in the `Authorization` header. The project and workspace are identified in the URL itself, here through the variables `ANTHROPIC_GOOGLE_CLOUD_PROJECT` and `ANTHROPIC_GOOGLE_CLOUD_WORKSPACE_ID`.

```bash
curl https://claude.googleapis.com/v1/projects/$ANTHROPIC_GOOGLE_CLOUD_PROJECT/locations/global/workspaces/$ANTHROPIC_GOOGLE_CLOUD_WORKSPACE_ID/invoke/v1/vaults \
    -H 'anthropic-version: 2026-10-21' \
    -H 'anthropic-beta: managed-agents-2026-04-01' \
    -H "Authorization: Bearer $(gcloud auth application-default print-access-token)"
```

The curl command above is how List Vaults, the beta `GET /v1/vaults` endpoint, is called on Google Cloud (Anthropic managed).